A systems analyst at a manufacturer with several plants is reviewing an incoming request record. It has no contact person and no reply date, and she has to judge whether the top of the record is still valid.

Under the intake form contract of the claude-for-manufacturing plugin, six header fields are required: `contract_version`, `site` (which plant would build it), `customer`, `received_at`, `source_documents` and `field_sources`. The `source_documents` list names every file in the package with its name, type and page count, and `field_sources` maps each field to where it came from.

Three header fields are marked "Degrades" and may be null: `contact`, `rfq_reference` (the customer's own reference) and `response_deadline`. The analyst's record can therefore lack a contact and a deadline. One more field, `supersedes_rfq`, is optional and is set when this RFQ, or request for quote, revises an earlier one.